**A user disconnected their Slack integration in our app but still uses two other services through our agent. How do I wipe just the Slack token from their Claude Managed Agents vault?**

Archive that single credential. The path takes both the vault's ID and the credential's ID:

```
POST /v1/vaults/{id}/credentials/{cred_id}/archive
```

This purges the credential's secret payload. Its key (`mcp_server_url` or `secret_name`) stays visible and becomes available for a replacement, which helps if the user reconnects later. Avoid `POST /v1/vaults/{id}/archive` here, since the vault-level call cascades to all three credentials. Credentials are re-resolved periodically, so the archival also takes effect in running sessions without a restart. Send the `managed-agents-2026-04-01` beta header, as vaults are in beta on every model.